The send-to-user tool runs on the client side and gives a long, asynchronous Claude Fable 5 agent a channel to the user that does not end the agent's turn. Its input is the message to display. Your application renders that input directly in the UI and returns a simple acknowledgement as the tool result. Tool inputs are never summarized, so the wording arrives verbatim. Claude Fable 5 rarely calls the tool unless the system prompt tells it to.

```json
{
  "name": "send_to_user",
  "description": "Display a message directly to the user. Use this for progress updates, partial results, or content the user must see exactly as written before the task finishes.",
  "input_schema": {
    "type": "object",
    "properties": {
      "message": {
        "type": "string",
        "description": "The content to display to the user."
      }
    },
    "required": ["message"]
  }
}
```